A dental practice has moved across town and opened a new front-desk mailbox. The office manager, who prepares the practice's emails with Claude, wants to know whether his email app has anything for street addresses and account email addresses.

The Constant Contact app for Claude includes five address tools:

```
getPhysicalAddress
putPhysicalAddress
addPhysicalAddress
retrieveEmailAddresses
addAccountEmailAddress
```

The names fall into two groups. Three concern a physical address: getPhysicalAddress, putPhysicalAddress and addPhysicalAddress. Two concern email addresses: retrieveEmailAddresses and addAccountEmailAddress. For the manager, the first group relates to the practice's new location and the second to its new mailbox. All five appear among the 14 tools on the Constant Contact listing in the Claude marketplace.